**Briefing: the February 2026 update to Claude Code on desktop**

On February 20, 2026, Anthropic announced a set of updates to Claude Code on desktop. The release covered four areas: previewing running apps, automatically reviewing code, automatically fixing and merging pull requests (PRs), and switching between desktop, mobile and the command-line interface (CLI). Anthropic described the aim as closing the development loop, so that a developer can go from writing code to merging PRs in one place and spend less time on the toil around code.

**At the start of the loop.** The desktop app gained the ability to start dev servers and show the running app inside its own interface. Claude looks at the webapp UI, reads the console logs, catches errors and keeps iterating. The developer no longer has to switch to a browser and describe by hand what is on the screen.

**At the end of the loop.** Two settings apply to pull requests for code hosted on GitHub. With auto-fix enabled, Claude automatically attempts to fix any failures it detects in CI (continuous integration) checks. With auto-merge enabled, Claude attempts to merge the PR once all checks pass. The user has to enable these settings, and Anthropic described both as attempts.

**Availability.** Anthropic said the updates were available to all users on the day of the announcement. Getting them meant updating an existing copy of Claude Code on desktop or downloading the app.